Yesterday an in-house lawyer at an online course company sent a hosting provider a sworn request to restore a removed lecture video. Now she has to track what happens next, including the chance that the complainant sues.

The takedown skill in the ip-legal plugin of Anthropic's claude-for-legal repository covers the period after a DMCA counter-notice is submitted. It tells Claude to write a record at:

```
<matter-folder>/takedown/<slug>/counter-submission.md
```

The record captures the service provider, the date submitted, the confirmation ID, the calendared end date of the 10–14 business-day watch window, a watch for a suit filing in the claimant's district, a plan if the content is restored and a plan if suit is filed.

The window matters because, as the skill explains it, a counter-notice puts content back up unless the original sender sues within 10–14 business days.